**Q: Engineering wants shorter waits, finance wants a smaller Claude invoice. Two separate reports, or one?**

Keep the two numbers side by side. The claude-api skill covers time per completed task with `latency-optimize` and spend with its sibling `cost-optimize`. If both goals apply to your application, use the workflows together and give every results table a time column and a cost column, so each candidate change shows its seconds and its dollars in the same row. `latency-optimize` also reports quality with those figures. Where a faster result depends on paying more, it shows next to that result what the changes that add no cost achieve alone. Adding no cost refers only to dollars: such a change can still alter answers until an eval shows otherwise.